A new user who does not yet know which community legal skills suit their practice can get a recommended starter pack by answering four kinds of question: practice type, industry, team size and comfort with tooling. The Legal Builder Hub plugin, from Anthropic's `claude-for-legal` repository, matches those answers to community skills and installs whichever ones the user selects. The interview and the recommendation are the same step, run on first use with this command:

```
/legal-builder-hub:cold-start-interview
```